Anthropic's customer support agent guide, one of five production guides to common use cases on Claude Platform, is about building chatbots with Claude. The chatbots it describes are intelligent and context-aware, and their purpose is to enhance customer support interactions. Classifying and routing tickets is a different topic, handled in the ticket routing guide.